Before anyone has confirmed or answered a tool call in a Claude Managed Agents (beta) session, the TypeScript reference loop has no recorded state for it and uses the permission on the event itself:

```typescript
const state = states.get(call.id) ?? call.evaluated_permission;
```

A confirmation result or `"closed"` later lands in the `states` map and takes precedence. The call events themselves (`agent.custom_tool_use`, `agent.tool_use`, `agent.mcp_tool_use`) are kept by ID in `calls`. Processed event IDs go into the `seen` set, and the `AbortController` that can cancel each running step lives in `tasks`.